**My chat UI streamed half a paragraph before Claude refused. Should that fragment stay on screen while I retry on another model?**

Take it down. With Resumable Messages (beta on the Claude API, header `resumption-2026-10-08`), the block that the refusal cut off is an incomplete block, and the model you retry on never sees it.

This holds for both ways of retrying. In one, `messages` ends in all the turn's complete blocks and the other model takes over. In the other, `messages` has none of them and the other model starts again. Either way, remove the incomplete block from your application's display, since the new model works without it.